A developer relations lead spends his mornings answering questions whose answers are already published, and his afternoons hearing that a published example no longer runs. Anthropic's case study of Mintlify, a developer documentation platform, describes these as the two persistent problems that Mintlify's customers faced before Mintlify adopted Claude. First, developer relations teams were overwhelmed by repetitive questions already covered in documentation, which took significant support resources at enterprise customers with thousands of API developers. Second, documentation couldn't keep pace with rapidly evolving codebases. API endpoints changed, code examples became outdated and parameter names drifted, often unnoticed for weeks or months. Technical writers who reviewed commits manually couldn't keep up with the volume of changes, and the gaps eroded developer trust. Mintlify answered with a Claude-based assistant for questions and an agent that keeps docs synchronized with code.